**Exact host versus subdomain wildcard in Claude Tag**

`example.com` and `*.example.com` never match the same host in a Claude Tag domain entry, which is an allow or block entry in a Bundle. The exact form matches that one host only. The wildcard form matches every host under `example.com` at any depth, such as `api.example.com` and `eu.api.example.com`, and excludes `example.com` itself. These rules belong to the Claude Tag API, a beta available only to Claude Enterprise organizations.